**Q: Which government documents on Zero Trust should I look up, and who publishes them?**

Anthropic's Zero Trust for AI agents guide lists government Zero Trust guidance from three countries:

- **Australia:** "Guiding principles of Zero Trust", from homeaffairs.gov.au.
- **United Kingdom:** "Introduction to Zero Trust", from NCSC.gov.uk.
- **United States:** the Zero Trust Maturity Model from CISA.gov, the Zero-Trust Implementation Guides (ZIGs) from NSA.gov, and SP 800-207 from NIST.gov.

Australia and the United Kingdom each have one entry in the guide's list, while the United States has three, one each from CISA, the NSA and NIST.